**No error, higher spend: a trap in older request configs**

Nothing fails and responses keep arriving, yet a migrated Claude app pays more than it needs to. Since no crash occurs, a developer is never compelled to investigate, which makes this failure more harmful than an outright refusal. Checking request parameters against the current API surface before measuring is the step meant to expose it. One known cause is the period-correct legacy thinking configuration, which runs everywhere and raises cost.